**A Managed Agents agent continued without an image or document that seems valid**

An agent in the Claude API's Managed Agents beta can leave out an image or document even though nothing is necessarily wrong with the item. This happens when a model request is rejected for a reason with no dedicated error type, and the agent carries on without that content. The session reports it in a `session.error` event whose error includes `message`, `retry_status`, `event_id`, and `content_index`; the last two can be `null`. The error's `type` is `media_rejected_error`.